**The `user.message` initial event**

`user.message` is an event type allowed in the `initial_events` of a deployment created with `POST /v1/deployments` (Claude API, beta Managed Agents). It sends a user message to the session. Its `content` field is an array of content blocks, and each block has type `text`, `image`, `document` or `redacted`. A `redacted` block stands in as a placeholder for content withheld by Anthropic model policy.

```json
{
  "type": "user.message",
  "content": [{"type": "text", "text": "List the failing tests."}]
}
```